**Lecture notes: the raw tool format of the Claude API and who still types it**

*When the raw format matters.* The Claude SDKs include a Tool Runner (beta) that generates tool schemas from code in several languages. Developers outside those paths write the definition as JSON themselves. That group consists of anyone taking the manual tool-use approach, anyone on an SDK without tool runner support, and PHP developers using `BetaRunnableTool`, which joins a run closure to a hand-written schema.

*The three required parts.* A tool has a `name`, a `description` and a JSON Schema for its inputs, stored under the key `input_schema`. JSON Schema is a notation for describing the shape of JSON data. Here the schema has `"type": "object"`, a `properties` map with one entry per parameter, and a `required` array.

```json
{
  "name": "get_weather",
  "description": "Get current weather for a location",
  "input_schema": {
    "type": "object",
    "properties": {
      "location": {
        "type": "string",
        "description": "City and state, e.g., San Francisco, CA"
      },
      "unit": {
        "type": "string",
        "enum": ["celsius", "fahrenheit"],
        "description": "Temperature unit"
      }
    },
    "required": ["location"]
  }
}
```

*Open and closed parameters.* Compare the two properties. `location` is free text, because the set of places cannot be listed. `unit` has exactly two acceptable values, so it adds the `enum` keyword, which spells them out. Any parameter with a fixed set of values should be declared that way.

*Exercise.* A PHP developer adds a `priority` parameter to a `send_email` tool, and it may be `low`, `normal` or `high`. The developer edits the schema by hand, since `BetaRunnableTool` does not generate it, and places this entry in `properties`:

```json
"priority": {"type": "string", "enum": ["low", "normal", "high"], "description": "Message priority"}
```